**Side by side: the media-erasure and verify roles for EFS on Amazon S3**

Two of the five retained-data roles in the Enterprise Frontier Safeguards (EFS) Terraform setup file hold `s3:DeleteObjectVersion`, the action that permanently removes an object version. They use it on different prefixes of the customer's bucket and for different jobs.

| | media-erasure | verify |
|---|---|---|
| Policy name | `anthropic-media-erasure` | `anthropic-verify` |
| Job | erasing media | "Test setup" and later checks |
| Statements | 2 | 9 |
| Hard delete under | `media/*`, `safeguards-data/media/*` | `verify/*`, `safeguards-data/verify/*` |
| `s3:ListBucketVersions` | the same two media prefixes | the same two verify prefixes |
| `s3:PutObject`, `s3:GetObject`, `s3:GetObjectVersion`, `s3:DeleteObject` | none | on probes under the verify prefixes |
| Reads bucket configuration | no | yes |
| KMS | none | `kms:GenerateDataKey` and `kms:Decrypt` through S3, plus `kms:DescribeKey` |

The media-erasure role can find media versions and delete them. Its policy gives it no way to read or write an object.

The verify role writes and deletes only its own probe objects. Its encrypt and decrypt grant, `EncryptAndDecryptThroughS3`, has a `kms:ViaService` condition, as do the statements of the same name on the transcripts and review roles.

Five of the nine verify statements cover calls that Anthropic was not making when the file was written. They are there so that a later use needs no update:

- `ReadInventoryManifests` gets inventory `manifest.json` and `manifest.checksum` files.
- `ListInventoryReports` lists `inventory/*` and `safeguards-data/inventory/*`.
- `ReadBucketTags` allows `s3:GetBucketTagging`.
- `ReadIntelligentTieringConfiguration` allows `s3:GetIntelligentTieringConfiguration`.
- `DescribeBucketKey` allows `kms:DescribeKey` on the bucket's key.

These policies come from the review-only copy. The file that a customer runs comes from the **Connect storage** dialog box.